**A teammate's Python call returns Claude's reasoning summary. How would the same request look in a shell script with `ant`?**

In the Python SDK, the relevant argument to `client.messages.create` is `thinking={"type": "adaptive", "display": "summarized"}`. It requests adaptive thinking, where Claude decides when and how much to think, with a summary in each `thinking` block. The `ant` CLI takes the request as a YAML heredoc, and that dictionary becomes a nested `thinking:` key:

```bash
ant messages create <<'YAML'
model: claude-opus-5-6
max_tokens: 16000
thinking:
  type: adaptive
  display: summarized
messages:
  - role: user
    content: Plan a no-downtime move of a 2 TB orders table.
YAML
```

Keep the `display` line, because Claude Opus 5.6 defaults to `omitted`, which leaves the `thinking` field empty.